Spending caps are in place on every agent at an events-ticketing nonprofit, and the developer treats that as containment. One API key drives both the donor-facing assistant and a back-office agent, and it can reach several workspaces.

A budget in Claude Managed Agents (beta) limits cost only. Until the cap is hit, it places no restriction on the agent's actions. Workloads that deserve different levels of trust belong in separate workspaces, with each workload confined to a single one.

The preferred way to confine a workload is a Workload Identity Federation rule that is enabled only in its workspace. Where that is not possible, use an API key scoped to that workspace. The shared key should be replaced, because a workload with access to several workspaces can act in any of them.